**"Share resources with this group" in Claude**

"Share resources with this group" is a group visibility setting that an organization owner turns on. A group needs it in order to appear when you try to share a skill, a package of knowledge and workflows for Claude. Sharing a skill with a group is limited to Enterprise plans and also requires the Share with groups toggle. Contact your organization owner if a group you expect to see is missing.